**Claude 3 Haiku: comparative latency**

Claude 3 Haiku was identified as the Claude model with the fastest comparative latency in the evaluation of the Claude Cookbook guide on retrieval augmented generation, published July 2, 2024. Latency here means how long a model takes to respond, and "comparative" means ranked against the other Claude models. The reference answer and the answer produced by the RAG system agreed on this. The ranking belongs to the Claude 3 era and describes the model lineup of that time.